**Q: How long should my code wait after a Zoom 429 before trying again?**

The `apiCallWithBackoff` example in the common-errors reference of the partner-built Zoom plugin for Claude waits the number of seconds in the `Retry-After` response header. If that header is absent, it waits `Math.pow(2, attempt)` seconds. It then retries, and it throws "Max retries exceeded" once the attempts run out (`maxRetries` defaults to 3).

```javascript
async function apiCallWithBackoff(url, options, maxRetries = 3) {
  for (let attempt = 1; attempt <= maxRetries; attempt++) {
    const response = await fetch(url, options);

    if (response.status === 429) {
      const retryAfter = response.headers.get('Retry-After') || Math.pow(2, attempt);
      console.log(`Rate limited. Retrying after ${retryAfter}s`);
      await sleep(retryAfter * 1000);
      continue;
    }

    return response;
  }

  throw new Error('Max retries exceeded');
}

function sleep(ms) {
  return new Promise(resolve => setTimeout(resolve, ms));
}
```

Any response other than a 429 is returned straight away.